A freelance developer works on two clients' projects from one laptop. Resuming the first client's Claude Code conversation about a ticketing site gives a 403 error, even after signing in again. A key for the second client is still set in the shell.

In Claude Code and the Claude Agent SDK, a conversation from another organization can get a 403 error on any model, and it needs a credential from the organization it came from. The first step is to unset any key or token from another organization, because it can override other credentials. Then one of three routes applies:

- On a personal machine like this laptop, sign in to the original organization.
- In a workload such as a CI job or a server, use that organization's Workload Identity Federation settings.
- With no sign-in or federation settings for it, use one of its Developer API keys.